**`idle` after completed work, and `idle` before it**

`idle` is the status that a Claude Managed Agents session (beta) takes when it completes its work; `terminated` is not used for success. The same status appears in unfinished situations as well. The agent may be holding for a user message, it may need a tool confirmation, or a workflow run may still be open. Seeing `idle` therefore shows that the agent is waiting for input, and it does not establish that the task is done.